Cache writes are what Claude's prompt caching bills when content is first stored, and there are two kinds. The 5-minute write costs 1.25x the model's base input price and saves money after one read. The 1-hour write costs 2x the base input price and saves money after two reads. On Claude Sonnet 4.6, whose base input price is $3 per million tokens, the writes cost $3.75 and $6 per million tokens respectively.